A triage reference in Anthropic's oncall-kit repository has five parts: Symptoms, First checks, Correlation table, Known causes and Escalation. Every row of the correlation table carries provenance. In the kit's fictional runner-infra example, provenance means a count of how often the pattern was seen plus the incident IDs, as in `(seen 2×: INC-108, INC-122)`. A row can also be marked unverified, as in `(seen 1×, unverified: INC-125)`. Those incident IDs are invented for the example.